The cold-start-interview skill in the corporate-legal plugin of Anthropic's claude-for-legal repository has a migration step. It applies when a populated CLAUDE.md, meaning one with no `[PLACEHOLDER]` markers, exists at the old cache path but not at the config path. The old location is:

```
~/.claude/plugins/cache/claude-for-legal/corporate-legal/*/CLAUDE.md
```

In that case Claude is told to copy the file to `~/.claude/plugins/config/claude-for-legal/corporate-legal/CLAUDE.md` and tell the user what was migrated.